# Code review: a coordinator roster in Claude Managed Agents

The code under review creates the coordinator for a sales-proposal workflow, modeled on a Claude Cookbook example. It uses the Anthropic Python SDK and the Managed Agents beta. `MODEL` defaults to `claude-opus-5`, `BETAS` is `["managed-agents-2026-04-01"]`, `COORDINATOR_PROMPT` stands for the system prompt text, and the three roster entries are the IDs of agents created earlier.

```python
coordinator = client.beta.agents.create(
    name="Proposal Writer",
    model=MODEL,
    system=COORDINATOR_PROMPT,
    tools=[{"type": "agent_toolset_20260401"}],
    multiagent={
        "type": "coordinator",
        "agents": [prospect_researcher, case_study_picker, pricing_modeler],
    },
    betas=BETAS,
)
```

**Comment 1: keep web search off `pricing_modeler`.** Every roster entry here is a full agent with its own model, prompt and toolset, so access can be set role by role. The pricer should work from `pricing_rules.md` and the seat count. Because it only has the rules file, it cannot look up a competitor's list price online, and handing it the researcher's tools would remove that protection.

**Comment 2: do not move case-study reading into the coordinator.** Seven files look small enough to read inline, but that is the size of the demo library. In production `case_study_picker` would read hundreds of files, and that volume belongs in the picker's context rather than the coordinator's.

**Comment 3: the system prompt should describe routing.** The coordinator's role is to settle the order of steps and the hand-offs, such as passing the researcher's priorities to the picker once they arrive. Research, case-study selection and pricing stay with the specialists, and the coordinator writes the proposal from what they report.